**I'm turning invoices into records, and my parser expects one specific JSON shape. Does the Claude API have something for controlling the format of the reply?**

The feature you want is called structured outputs. On Claude Platform, structured outputs makes Claude's response conform to a JSON schema that you supply. A JSON schema is a description of the shape that a piece of JSON should have.

In your invoice service, you would write a schema that describes the record your parser expects and give it to Claude through structured outputs. Claude's response then follows that schema. You, the developer, own the definition of the shape, so the schema is the place to express what your downstream code needs.